Does removing a header require knowing exactly how its name was capitalized? With the `anthropic` Python SDK 1.x it does not. Removal uses the same case-insensitive comparison that the SDK applies when a later header replaces an earlier one, so a name typed entirely in lower case still matches an entry such as `X-Build-Id`. The mechanism that performs this removal is `omit`.